Greta inherited a sprawling Python codebase at a logistics firm. It has no tests, the same helper is duplicated in several files, and nobody remembers what half the modules do. So far she has been pasting snippets into a prompt one by one and retyping the suggestions.

Claude's Text Editor Tool is the better fit, because it turns Claude into a code assistant that works on the files themselves. With it, Claude can read existing code and provide analysis, create new files and functions, modify existing code, set up test files, and refactor code across multiple files.

To get there, Greta provides the tool version for her model, which is `text_editor_20250728` for Claude 4 and later, and writes handlers for its four commands: `view`, `str_replace`, `create` and `insert`. Claude has only the tool's schema built in, so her code applies each change to the files.